Before launch, the team behind a flower-delivery card-message generator runs a failure drill. They block the address where the app renews its short-lived Claude API token. For about a minute and a half nothing breaks, and then an error appears.

That pattern is the Anthropic SDK's two-tier refresh schedule for Workload Identity Federation, in which a workload's identity-provider JWT is exchanged for an Anthropic token that the SDK caches. At 120 seconds before expiry comes the advisory refresh. The SDK attempts a new exchange, and if the token endpoint is unreachable it keeps serving the cached token, which remains valid for roughly 90 more seconds. At 30 seconds before expiry comes the mandatory refresh. A failed exchange at that point results in an error, since the cached token is too close to expiry to be safe. The team's error handling belongs around that second case.